Ruben is writing a timeline component that replays what an agent did during a logistics task. Before adding a sort step, he wants to know where the entries sit in the response and what order they arrive in.

For Claude Managed Agents on Amazon Bedrock, the beta List Session Thread Events endpoint (`GET /anthropic/v1/sessions/{session_id}/threads/{thread_id}/events`) returns a field named `data`. It is an array of `BetaManagedAgentsBedrockSessionEvent` objects, which are the events for the requested thread. The array is ordered by `processed_at`, the timestamp that appears on an event with a value such as `2026-03-15T10:00:00Z`.

Since Ruben's timeline is keyed on that same timestamp, he reads `data` as it arrives and draws one row per event. When a response also includes a `next_page` cursor, more events remain, and he requests them with the `page` query parameter.